**What exactly is a "subagent" in Claude Code? I keep seeing the word and nodding along.**

A subagent in Claude Code is an isolated assistant that you can delegate a task to. It does its work separately from your main conversation, in its own context window, which is the working space holding the material the model has in view for that task. When it finishes, the subagent returns a focused summary to the main session. The two defining traits are separation and a concise result: the delegated work happens apart from your main thread, and what comes back is the information you needed from it.